**Tempted to rename the entry while switching to HTTPS?**

Leave it alone. Renaming an issuer entry, swapping providers, or letting caller IDs shift during the HTTPS move for self-hosted Claude Managed Agents (needed when upgrading from 0.17.0 or earlier) can lock people out of what they own or hand them someone else's resources. The reason is how the server tracks owners. It uses two values: the entry's `name` and the caller's subject, which is whichever ID the `subject_claim` setting selects.